An onboarding script at a furniture design configurator skipped a step, and the call that links its Claude workspace to a Google Cloud Storage bucket failed. The developer is tempted to register a fresh bucket and also worries about half-saved settings.

For Admin API attach requests in Enterprise Frontier Safeguards (EFS, in beta), read `error.details.error_code`. `storage_not_attachable` means that the bucket isn't activated, or that `external_storage_id` doesn't name External Storage (Anthropic's record of a bucket) in your organization. Activate the bucket or correct the ID, then resend. If the `message` gives another reason, contact your Anthropic account team.

For `storage_verification_failed`, do what `error.details.failed_checks` says, and contact the account team before registering another bucket. A request that fails with either code changes nothing, unless its `message` lists changes that were saved.